The morning pulse in the Claude for Manufacturing plugin runs unattended overnight, so it depends on either a live connector or a file that arrives on a schedule. A file that a user drops into the chat by hand still works for a first run. The `onboarding` skill has Claude confirm such a file like other exports, log its cadence as "manual, not scheduled", and tell the user, "That works today," before offering the export spec for IT.